Freelance photographer Lena needs to send a client a finished album. She half remembers making a web address for that folder last month, and she would rather not create a second one if the first still exists.

The Dropbox plugin for Claude handles this through shared links, the links Dropbox uses to share a file or folder with other people. The plugin can do three things with them: inspect a link, create a new one, or reuse an existing one. These actions take place after confirmation, so Lena confirms before it proceeds. She can ask Claude to check the album's existing link and reuse it, or she can ask for a new one in the style of the example from the plugin's marketplace listing: "Create a shared link for the Launch folder."